**Q: I've done this on AWS with a workspace header. Moving to Google Cloud (Anthropic managed) now. Where do my project and workspace go when I delete a Managed Agents session?**

Both move into the URL path. For the beta Delete Session call on Google Cloud (Anthropic managed), the host is `claude.googleapis.com`, followed by the project, `locations/global`, the workspace ID, and finally `/invoke/v1/sessions/` with the session ID:

```bash
curl https://claude.googleapis.com/v1/projects/$ANTHROPIC_GOOGLE_CLOUD_PROJECT/locations/global/workspaces/$ANTHROPIC_GOOGLE_CLOUD_WORKSPACE_ID/invoke/v1/sessions/$SESSION_ID \
    -X DELETE \
    -H 'anthropic-version: 2026-10-21' \
    -H 'anthropic-beta: managed-agents-2026-04-01' \
    -H "Authorization: Bearer $(gcloud auth application-default print-access-token)"
```

Unlike the Claude Platform on AWS example, this one sends no `anthropic-workspace-id` header. Deleting the session is permanent.